A founder building a grant-proposal writer is drafting a cost forecast. Proposals are long, and she fears that involving a top-tier model means paying its rate for every page.

The advisor tool suits this case. It is in beta on the Claude API, Claude Platform on AWS and Claude Models on Google Cloud (Anthropic managed), with the header `advisor-tool-2026-03-01`. A lower-cost executor such as `claude-haiku-5-5` writes the proposal and consults an advisor such as `claude-opus-5-6` for a plan or course correction.

For the forecast, an advisor's output typically runs 400 to 700 text tokens. Counting its thinking, the total is typically 1,400 to 1,800 tokens. Those tokens are billed at the advisor's rates.

The savings arise because the advisor never generates the full final output. The executor produces the proposal itself, at its lower rate.